With `max_tokens` at 8000, a fixed thinking budget for an older Claude model can be anything from 1024 to 7999: the floor is 1024 and the budget has to stay below `max_tokens`. This approach belongs to older models only, since Opus 4.6 and later, Sonnet 4.6 and later, and Fable / Mythos 5/5.1/5.2 should use adaptive thinking. Where a fixed budget is the right tool, the Claude API expresses it as `thinking: {type: "enabled", budget_tokens: N}`.